Halfway through booking a meeting room, Aiyana's scheduling server needs something more from the app that launched it. Her first attempt prints a fresh JSON-RPC call to standard output and waits for a reply, which never comes.

That approach is prohibited for a Model Context Protocol (MCP) server on the stdio transport, where the client runs the server as a subprocess and reads its `stdout`. Under specification version 2026-07-28, the server MUST NOT write JSON-RPC requests to `stdout`. No answer could arrive in any case, since the client MUST NOT write JSON-RPC responses to the server's `stdin`.

The mechanism that fits is the Multi Round-Trip Requests pattern. Server-to-client interactions are carried in `InputRequiredResult` replies. Aiyana's server should therefore answer the client's booking request with an `InputRequiredResult` instead of issuing a request of its own.